Time-to-assignment tracks how quickly support tickets are assigned after they are submitted. Faster assignment generally leads to quicker resolutions and improved customer satisfaction. Best-in-class systems often average under 5 minutes. Many aim for near-instantaneous routing, which is possible with implementations built on a large language model (LLM). A team evaluating ticket routing with Claude can use the metric, though it is also relevant to systems without an LLM.